To show how founders building on Claude work with the company behind it, Anthropic published unscripted conversations between those founders and the Anthropic engineers embedded in their work. The companies represented are Cursor, Legora, Lovable, Replit, Cognition and Genspark, each through one of its leaders. Anthropic collects these conversations on a page called Problem Solvers, found at claude.com/problem-solvers.